Students use a university's advising chat to check course prerequisites, and advisors want each reply tied to the catalog wording. The Go developer already sends catalog entries as Claude API `search_result` blocks, which pass retrieved text to Claude, and is now scrolling through `anthropic.MessageNewParams` in search of the setting that turns references on.

The setting sits on the search result block itself. In the Anthropic Go SDK, `anthropic.SearchResultBlockParam` has a `Citations` field of type `anthropic.CitationsConfigParam`, and its `Enabled` is set to `anthropic.Bool(true)`:

```go
entry := &anthropic.SearchResultBlockParam{
    Source:    "https://catalog.example.com/chem-201",
    Title:     "CHEM 201",
    Content:   []anthropic.TextBlockParam{{Text: "Prerequisite: CHEM 101."}},
    Citations: anthropic.CitationsConfigParam{Enabled: anthropic.Bool(true)},
}
```

The response uses the same field name for a different job: `Citations` on each returned `TextBlock` carries the cited text, which the chat can show to students and advisors.